**How a test script could merge or force-push in Claude Code**

A force-push or a merge can come from a test script even though Claude Code blocks Claude's direct `git` and `gh` commands for those actions when Claude acts without a message from you. The gap exists because only the command that launches the script is checked, under the permission mode of the session. Once running, the script has your credentials. This holds for your tests and for other programs from your branch that Claude runs during a watch, the pull request work started by `/ship` or `/steward`.